The verification file is finally live at `/.well-known/mcp-registry-auth` on Samir's company site, and `key.pem` sits in his project folder. He is a backend developer who only needs the last step before publishing to the official MCP Registry, which is in preview.

That step is `mcp-publisher login http`, given the private key extracted from `key.pem`. For an Ed25519 key, which needs OpenSSL 3.0 or later:

```bash
PRIVATE_KEY="$(openssl pkey -in key.pem -noout -text | grep -A3 "priv:" | tail -n +2 | tr -d ' :\n')"
mcp-publisher login http --domain "${MY_DOMAIN}" --private-key "${PRIVATE_KEY}"
```

For an ECDSA P-384 key, the extraction uses `openssl ec` and the login gains a flag:

```bash
PRIVATE_KEY="$(openssl ec -in key.pem -noout -text | grep -A4 "priv:" | tail -n +2 | tr -d ' :\n')"
mcp-publisher login http --algorithm ecdsap384 --domain "${MY_DOMAIN}" --private-key "${PRIVATE_KEY}"
```

`MY_DOMAIN` is his domain, such as `example.com`. These extraction pipelines match the ones used for DNS login.